**Seeing prompts and Claude's replies in a trace**

Traces from the Anthropic Python SDK leave out the system prompt, the input messages, and Claude's reply by default. Recording them moves text that often contains user data into your observability backend, where that backend's retention policy applies rather than Anthropic's, so production should stay on `metadata_only` unless your data-handling policy allows exporting prompts. When it is appropriate, switch every client with `ANTHROPIC_OPEN_TELEMETRY_TRACES_CONTENT_MODE=content`, or switch a single client:

```python
client = anthropic.Anthropic(open_telemetry={"traces": {"content_mode": "content"}})
```

Spans then gain `gen_ai.system_instructions`, `gen_ai.input.messages`, and `gen_ai.output.messages`. This OpenTelemetry support is beta, and the setting is named `content_mode`.